Lessons in a language-tutoring app run long, and each learner message is followed by a hint meant for one reply only. The developer worries that when a hint disappears from what Claude sees, the whole lesson gets processed again without the cache.

With the Claude API's turn-scoped system messages, that doesn't happen. These are `role: "system"` messages with `clear_at: "next_user_message"`, a beta enabled by the `mid-conversation-system-clear-at-2026-08-21` header. A hint is cleared (kept in the array, but rendering nothing) on the request that adds the next user message.

Suppose the order is learner message A, hint, tutor reply, learner message B. On the request that adds B, a `cache_control` breakpoint on A, or anywhere before A, still matches. When the breakpoint sits on A, the tutor reply between the cleared hint and B is the only assistant turn reprocessed. So put the breakpoint on the last block of the user turn the hint follows.